**Persistent context for contract review: how Projects in Claude work**

Contract review at volume depends on consistency, yet a firm's standards often sit in shared drives or in the heads of senior associates. In an ordinary conversation with Claude, a reviewer would have to explain those standards again for each contract. Projects in Claude remove that repetition by providing persistent context. Playbooks, templates and term lists are uploaded once, and Claude references them automatically in every conversation within that Project. This suits high-volume work such as reviewing non-disclosure agreements (NDAs).

Two parts of a Project carry the firm's approach. Project knowledge holds reference documents, and the custom instructions field holds directions for Claude. Claude can draft the content for both. A firm uploads its playbook, its standard template and its list of unacceptable terms, then asks for a review standards guide that captures its voice, tone and structure, along with project instructions that tell Claude to reference the guide and apply the firm's approach.

The NDA review example in Claude Academy, built around a firm that handles about 30 NDAs a week, shows the result. Claude produced an NDA Review Standards Guide as a Word document, covering voice and tone, comment structure, severity definitions, standard terms, unacceptable terms, escalation triggers and a quality checklist. The second file was a set of ready-to-paste project instructions in Markdown.

Other departments with established practices can use the same method. A marketing team can document its brand voice, a finance team can capture its reporting standards, and a research team can codify its methodology.